**Migration order from Claude Haiku 3.5 or Claude Haiku 3**

The path from Claude Haiku 3.5 or Claude Haiku 3 to Claude Haiku 5.5 runs in two stages for Messages API code.

1. Make every change that a move from Claude Haiku 4.5 requires. Examples are recounting tokens, switching to adaptive thinking, removing `temperature`, `top_p` and `top_k`, and replacing assistant prefill (a final assistant turn that the model continues).
2. Make the additions for the older models: the model ID, the code execution and text editor tool versions, two stop reasons, trailing newlines in tool call strings, and a prompt review.